Two teams at the same company show very different usage numbers for their AI coding tool, and a VP of engineering wonders whether one of them is doing something wrong.

The Claude Code ROI guide by Kashyap Coimbatore Murali says that actual Claude Code usage patterns depend on four things. Workflow complexity is one, since simple bug fixes differ from architectural reviews. Developer preference is another: some use "ultrathink" for complex analysis, while others prefer iterative conversations. Project phase matters too, whether initial development, maintenance or refactoring. Team collaboration patterns also count, meaning individual work versus pair programming with Claude.

The guide advises using telemetry data as input for an organization's own value assessment framework. For the VP, that means reading each team's numbers against its kind of work, its project phase and its habits.